**Questions and answers on Zoom MCP scopes**

These answers reflect the `zoom-mcp` skill in the partner-built Zoom plugin for Claude, found in anthropics/knowledge-work-plugins.

*Are Zoom MCP scopes the same as the REST scopes?*
No. The skill says Zoom MCP has MCP-specific granular scopes, different from the older broad REST scopes. Its key list for the main server contains `ai_companion:read:search`, `meeting:read:search`, `meeting:read:assets`, `cloud_recording:read:list_user_recordings`, `cloud_recording:read:content`, `docs:write:import` and `docs:read:export`.

*How do the two search scopes differ?*
`meeting:read:search` is for searching and viewing meetings. `ai_companion:read:search` spans Zoom Meeting, Zoom Chat and Zoom Doc and returns the results most relevant to the query.

*Which scopes cover recordings and assets?*
Listing all of a user's cloud recordings takes `cloud_recording:read:list_user_recordings`, whereas reading what is in a recording takes `cloud_recording:read:content`. Viewing a meeting's assets falls under `meeting:read:assets`.

*What do the Zoom Docs MCP tools need?*
According to the official docs page that the skill cites, the documented Docs tools use two granular scopes: `docs:write:import`, to create a new file by import, and `docs:read:export`, to read file content as Markdown.

*Can a meeting be created or edited through Zoom MCP?*
The skill states that the current Zoom MCP tool surface does not expose deterministic meeting create, update or delete tools. A user who needs those explicit operations is routed to the plugin's `rest-api` skill.